**Per-user, domain and project stores**

Per-user, domain and project stores make up a recommended layout for memory in Claude Managed Agents (beta). Each user gets an individual memory store, shared domain knowledge lives in another, and project-specific context has its own. The layout replaces one large general-purpose store. Its benefit comes from how capacity is measured: every store has a separate 10,000-memory limit, so tightly scoped stores are each less likely to fill up.